A firmware team for smart thermostats needs an agent to investigate a regression in the exact snapshot that shipped, not in whatever the main line of the repository holds today. Their workaround is a prompt asking the agent to switch revisions first.

Claude Managed Agents (beta, header `anthropic-beta: managed-agents-2026-04-01`) lets the session request state this. A `github_repository` entry in `resources` has a `checkout` field that accepts `{type: "branch", name: "..."}` or `{type: "commit", sha: "..."}`. The commit form fits a shipped snapshot:

```json
"resources": [
  {
    "type": "github_repository",
    "url": "https://github.com/owner/repo",
    "authorization_token": "ghp_...",
    "checkout": { "type": "commit", "sha": "..." }
  }
]
```

For ongoing work, the team would use the branch form, such as `{ "type": "branch", "name": "main" }`. Omitting `checkout` uses the repository's default branch. The `url` and `authorization_token` fields are required on the resource.